The `read` tool handles more than plain text. Part of `agent_toolset_20260401` in Claude Managed Agents, it reads a file from the local filesystem, and the formats it covers include text, images, PDFs and Jupyter notebooks. Its scope is local files. Content that sits at a URL is retrieved with a separate built-in tool, `web_fetch`.